The **Accept terms** button for Enterprise Frontier Safeguards (EFS), in beta on Claude Platform on AWS, is on the **Enterprise Frontier Safeguards** card of the Programs page in the Claude Console, at platform.claude.com/settings/programs. When the button isn't shown, click **Open Verification Portal** on the same page and then **Accept terms** in the portal, which can first ask you to confirm the program requirements. Skip all of this if your Anthropic account team already gave your organization access.